Where should a Go backend record which firmware revision an agent is supposed to analyze? A team making smart thermostats had been keeping a side table that mapped session IDs to revisions, and their launcher consulted it each time it started a container.

Claude Managed Agents (beta) has a place for this on the session itself. For a self-hosted sandbox, one that runs on the team's own infrastructure, the session's `metadata` field carries references to the files that need staging, such as an S3 path or a commit SHA. The Go and C# SDKs spell the field `Metadata`.

The field holds only the pointer, since Anthropic doesn't mount files or GitHub repositories into self-hosted sandboxes. The team's spawn script or `--on-work` handler retrieves the session with `GET /v1/sessions/{session_id}`, reads the SHA, and stages that revision in the working directory before any tool runs.